`@mcp.resource()` is the decorator in the MCP Python SDK that turns a function into a resource, meaning data that people can attach to a message. It takes an address and sits on the line directly above a function returning that data. In version 2 of the SDK:

```python
@mcp.resource("agenda://spring-workshop", mime_type="text/markdown")
async def spring_workshop_agenda() -> str:
```

One caution applies. If the function does not check who is asking, add the resource only when everyone able to connect to the MCP server is permitted to see what it returns.